Claude Platform on AWS and Microsoft Foundry match the Claude API in token counting coverage. Each makes the feature available for the Messages API across all models. Token counting returns the estimated total of input tokens for a message that has not yet been sent, which helps a developer manage costs, route a request to a model, or adjust a prompt's length. Neither platform narrows the feature to a short list of models.